On the roadmap for a freight-quote bot sits a budget slider that would let shippers adjust their monthly Claude spending from inside the product. A help article is the better plan, because with Linked billing (beta, Claude Platform) customers control the app's spend cap, its monthly US dollar limit, on Anthropic's pages.

A shipper's member with the Admin or Billing role opens Linked platforms in the Claude Console (`https://platform.claude.com/keys/linked-platforms`) and follows one of these paths:

| Goal | Clicks |
| --- | --- |
| Set or change the bot's cap | The app, then **Set spend cap** or **Edit spend cap** |
| Remove the bot's cap | The app, **Edit spend cap**, then **Remove cap** |
| Set or change the default cap | Under **Default spend cap**, **Set default** or **Edit** |

After removal, the bot uses the default cap, which covers linked apps without their own, or has no cap.